Once a commerce agent serves real customers or operators, the signal to watch is how each judged dimension trends, for example whether a trade-off was stated. The data comes from sampling live traffic and having a judge score it with the rubrics already written for the eval suite. This is the production occasion in the run pattern of commerce-evals, a skill within the commerce-builder plugin in anthropics/commerce-agents.